The next-steps decision tree that ends the `launch-review` skill, in the product-legal plugin of Anthropic's claude-for-legal repository, has five default branches:

1. draft the X
2. escalate
3. get more facts
4. watch and wait
5. something else

The skill calls these defaults "a starting point, not a lock-in," so Claude customizes the options to fit the launch review it has just written.